The brevo-ab-testing skill belongs to the Brevo Skills – Automations.app plugin in the Claude marketplace. According to the plugin's listing, it does three things: it designs A/B tests for Brevo email campaigns, it chooses appropriate measures of success, and it avoids declaring a winner from noisy data. An A/B test compares versions of a campaign against each other.